Messages pass among a browser, a back end, and `auth.claude.com` when a customer links their Claude organization to a product so that it pays for Claude usage. The browser is sent to an approval page on `auth.claude.com` and returns with a one-time code, which the back end then trades with `auth.claude.com` for a connection ID and OAuth tokens. That three-party pattern is the OAuth authorization code flow with PKCE, used by Linked billing in the Claude Platform OAuth beta.